**The breakpoint across two turns with a mid-conversation system message**

A `cache_control` breakpoint in the Claude Messages API belongs on the last block that does not change between requests: the end of the top-level `system` field, the end of the tool definitions, or a stable point in the history. A mid-conversation system message (`role: "system"` inside `messages`) goes after it, so the prefix hash is unchanged and the cache hits. One turn later, a message that is not turn-scoped (no `clear_at: "next_user_message"`) is stable history. The breakpoint can then move past it, by hand or through automatic caching, and it is read from cache like other turns.